`gcloud auth print-identity-token` is the gcloud CLI command that produces a Google identity token. For Workload Identity Federation (WIF) to the Claude API, in which that token is exchanged for a short-lived Claude API access token, it is run with the audience set to `https://api.anthropic.com` and with the email included:

```bash
gcloud auth print-identity-token \
  --audiences="https://api.anthropic.com" \
  --include-email
```